# Worked example: fixed input overhead for a desktop agent

A team builds an agent on Claude Sonnet 5 that operates a desktop through the computer use tool and edits files through the text editor tool. They want to know how many input tokens the tool declarations add before any task content.

**Step 1: the computer use toolset.** A toolset is a declaration that bundles several member tools. Computer use follows standard tool use pricing, and `computer_toolset_20260801` with its default members adds about 4,500 input tokens to a request. The figure is about 4,590 on Claude Sonnet 5 and about 4,520 on the other supported models. It includes the member tool definitions and the tool use system prompt, which is the system prompt that the API adds automatically to enable tools.

**Step 2: drop zoom.** The agent does not need the `zoom` member. Disabling it with `configs` removes about 410 tokens: 4,590 − 410 ≈ 4,180.

**Step 3: add the text editor.** Bash and text editor tools used beside computer use bring their own token costs. `text_editor_20250728` adds 974 input tokens on Claude 4.7 and later models and Claude Mythos Preview, and 745 on Claude 4.6 and earlier models. Claude Sonnet 5 takes the first figure: 4,180 + 974 ≈ 5,150. The editor's tokens are billed at the model's standard input and output prices.

**Step 4: confirm.** The toolset figures are approximate. The token counting endpoint estimates a request ahead of time, and the response `usage` gives the exact count afterward.

This estimate leaves out what the agent consumes while working, such as screenshots returned in tool results, which are billed as image input.